# From clinical record to recommendation in the Prior Authorization Review skill

Medical necessity assessment compares a request's clinical documentation with the criteria of a coverage policy. In Anthropic's anthropics/healthcare GitHub repository, the Prior Authorization Review skill assigns this work to its Intake & Assessment subskill, whose instructions to Claude cover what to extract, what counts as support, how to rate confidence and which rules decide the outcome.

Extraction comes under the name policy-aware extraction. The term means that Claude directs its reading of the clinical data toward what the coverage policy's criteria need.

Each criterion then receives a status, recorded in `waypoints/assessment.json` in this shape:

```json
{"criterion": "...", "status": "MET/NOT_MET/INSUFFICIENT", "evidence": [...], "notes": "...", "confidence": 0-100}
```

A status of "MET" may not be assigned without specific evidence. Claude is told to document the exact clinical facts that support every criterion.

Confidence is supposed to be honest. Low confidence should trigger warnings or human review, and a borderline case should be flagged so that a person examines it.

Turning these evaluations into a recommendation is governed by `rubric.md`, the file in which the skill's decision logic is configured. The subskill labels decision policy enforcement as critical. Claude must read `rubric.md` first, ahead of any decision, in order to understand the current policy. It must then apply the decision rules that the file specifies and follow the evaluation order set out there. Outdated or hardcoded decision logic is not to be used.

The skill's README adds that the output is a draft recommendation only, and that the payer organization remains fully responsible for all final authorization decisions.